**My mod uses a `*` hook and used to add a `$` noun on `engine.create`. It no longer does. How should I write it now?**

Hook `engine.create` by name. Since Claude Code 2.1.323, a `*` hook, a namespace hook or a negated hook on `engine.create` only observes, so none of them can add or withhold a `$` noun. The same release tightened `claude plugin validate`: it fails a mod whose `engine.create` hook isn't written in the one accepted form. That failure is confined to validation, because mods that are already installed keep loading. Your mod can therefore still load while its `*` hook merely observes.